A chief of staff at a wealth advisory firm has been asked to brief partners on bringing an AI system into the business. He needs to explain the available products, show that peers use them, and outline how an introduction might go. He is looking for one document that covers all three.

Anthropic's guide "Claude for the financial industry" is organized around those needs. According to its foreword, the guide walks through each Claude product, offers customer examples from across the financial industry, and gives tips on how to roll out Claude inside a firm.

The products it names are Claude, Claude Cowork, Claude Code, Claude for Microsoft 365, the Claude Platform and Claude Managed Agents. His briefing can draw on the product walkthrough for the options, the customer examples for evidence of peer use, and the rollout tips for the plan, noting that the author is Anthropic.